**`source` and `title` in a search result citation**

The `source` and `title` fields of a `search_result_location` citation come from the original `search_result` block, the content block in which you gave the Claude Messages API your text. `source` is a string. `title` is a string or null, so code that displays it should handle a null value. If the block you sent had `source` set to `https://docs.company.com/quickstart` and `title` set to `Getting Started Guide`, a citation of that block reports that URL and that title.